**Design note: detecting channel changes with the Claude Tag API**

Consider a service that mirrors Claude Tag channel settings into a local database. The Claude Tag API it relies on is in beta (header `experimental-claude-tag-2026-10-21`) and is restricted to Claude Enterprise organizations.

*What we store.* Each channel object carries its IDs, its settings along with the source of each, and the times when it was set up and last changed. The JSON `type` is `slack_channel`, and the `slack` field contains Slack's `workspace_id` and `channel_id`. Workspace objects share the same fields, except that `type` is `slack_workspace` and `slack` has `workspace_id` alone. One table layout with an optional channel column can hold both.

*How we use the timestamp.* The field `updated_at` (`updatedAt` in the Java and PHP SDKs, `UpdatedAt` in C# and Go) advances when a setting changes, whether through the API, in claude.ai, or in Slack. It can also advance for a change that never shows up in a response. The service therefore treats a newer timestamp as a trigger to re-read the channel, compares the settings with the stored copy, and reports a change only if they differ.

*What the timestamp misses.* Two kinds of change need separate handling:

- Attaching a Claude Tag Bundle to a channel, or detaching one, does not on its own move `updated_at`. The service tracks these by checking where each Bundle is attached.
- When a channel is shared across workspaces of an Enterprise Grid and a person changes its reply mode, `updated_at` might stay the same. For these channels the service cannot take an unchanged timestamp as evidence that the reply mode is unchanged.